Ingrid is a QA engineer writing an automated test for a feature that removes a memory store on Amazon Bedrock. Her test currently passes whenever nothing crashes, and she wants a stricter check on the reply body.

A successful call to the Claude API's beta Delete a Memory Store endpoint on Amazon Bedrock (`DELETE /anthropic/v1/memory_stores/{memory_store_id}`) answers with status 200 and a JSON object of three fields, shown here with placeholder IDs:

```json
{
  "id": "id",
  "memory_store_id": "memory_store_id",
  "type": "memory_store_deleted"
}
```

Ingrid's test can assert the 200 status, check that `id` and `memory_store_id` are present, and compare `type` with the exact string `"memory_store_deleted"`. She points the test at a throwaway store only, since deleting one can't be undone.